Whether you get to pick a cloud for your bucket comes down to the platform. Two platforms settle the question for you: Claude Models on Google Cloud (Anthropic managed) takes Google Cloud Storage, and Claude Platform on AWS takes Amazon S3. On Claude Platform, which is the Claude API configured through the Claude Console, either provider is accepted. These rules govern customer-owned storage in the beta Enterprise Frontier Safeguards (EFS) offering.